Halfway through a chat, a subscriber to a home-brewing advice app upgrades to the paid plan, which includes backup models, and the very next request fails with a 400 `thread_fingerprint_mismatch`. The app calls the Claude API with a message thread, the beta feature that holds a conversation on the server (header `message-threads-2026-08-12`), and the upgrade added the server-side `fallbacks` field to a thread created without it.

On the Claude API, a message thread sends `fallbacks` on every request or on none. Adding the field partway through triggers this error, and so does dropping it. Changing the field's value between requests is allowed.

For the upgrade, start a new thread: send the full conversation from your own copy with `"thread": {"type": "create"}` and `fallbacks`, then include `fallbacks` on each continue request. The rejected request used no tokens and left the old thread unchanged.